**Q: Ramp's code review bot: what's it built on, and how does it know what to check?**

Ramp invested in its own code review bot, built on Inspect, which CTO Rahul Sengottuvelu described as Ramp's background agents API. He discussed it in an Office Hours conversation with Boris Cherny, creator of Claude Code. The bot draws on two kinds of guidance. It pulls from memories of things Ramp especially wants to look for. In addition, certain teams write their own skill files that look for particular things, which lets them codify knowledge they have built up over the years. Sengottuvelu said these files allow people to move a little bit faster.